**We send a "your connection was removed" email on every vault-related webhook. One account closure produced several emails. Duplicate delivery bug?**

More likely it's the intended fan-out. In Claude Managed Agents (beta), a vault groups one end user's credentials, and an action on the vault also produces an event for each credential in it. Archiving emits `vault.archived` plus one `vault_credential.archived` per credential. Deleting emits `vault.deleted` plus one `vault_credential.deleted` per credential. Deleting a vault that holds two credentials therefore triggers three events.

The credential-level events have two possible causes: someone acted on that credential directly, or its vault was archived or deleted. Since your handler emails on both levels, it needs to account for the credential events that accompany a vault event.